**I'm brand new to Claude. Should I have anything ready before I start tweaking prompts, or do I just dive in?**

Have three things in place first. Anthropic's recommendation, as given in a reference answer in the evaluation set of the July 2024 Claude Cookbook guide "Retrieval augmented generation", is to begin prompt engineering only once you have:

1. A clear definition of your success criteria.
2. Ways to empirically test against those criteria.
3. A first draft prompt to improve.

Broader project work such as scoping use cases, designing integrations and preparing data may be useful, but those steps are not these prerequisites. In the guide's recorded run, the Claude 3.5 Sonnet judge failed an answer that listed them instead.